The account restriction on Claude Haiku 5.5 thinking blocks has a narrow reach. It says that `thinking` content blocks work only in the account that produced them or in a linked account, and it matters only to applications that store conversations and later replay them through a different account. An application that runs and continues all of its Claude Haiku 5.5 conversations in one account has nothing to change for this rule.